After switching a container image from root to an unprivileged user, a systems administrator at a university finds that the process serving Claude Code sessions exits at launch with `cannot create or write to base directory`.

The process is a runner in a Claude Code self-hosted environment (public beta, Team and Enterprise plans), which executes cloud sessions inside the organization's network. A runner needs write access to its base directory, set with `--base-dir` and normally `/workspace` by default. At startup, before registering, it creates that directory, confirms that it can write there, and exits with this message when it can't.

A runner started as root creates the default `/workspace` itself, which is why the old image worked. For a non-root runner, the administrator has two fixes: create the directory and give the runner's user ownership before starting it, or point `--base-dir` at a directory that user already owns.